**Q: Can `computer_20251124` stay in my tool list when I go from Claude Opus 5.5 to Claude Opus 5.6? We call the model through Amazon Bedrock.**

No. Claude Opus 5.5 and Claude Sonnet 5.5 accept that version of the computer use tool on Amazon Bedrock, but Claude Opus 5.6 rejects it there with a 400 error. The replacement is the `computer_toolset_20260801` toolset, and the move has three parts:

1. Declare `computer_toolset_20260801` in your tools, with no `name` or display dimensions.
2. Stop sending the earlier version's beta header.
3. Update your agent loop. Handle every `tool_use` block in a turn, read the action from each block's `name` rather than `input.action`, and echo each block's `toolset_name` on the matching result.

In Python, the tool entry is:

```python
tools = [{"type": "computer_toolset_20260801"}]
```